A bedtime story generator takes a one-line prompt and returns pages of text. Its throttling code, written in mid-2024, adds prompt and reply tokens together and compares the sum with one per-minute number. The developer notices that this counter no longer matches the limits the account shows.

The code reflects an older scheme. On November 20, 2024, Anthropic updated the rate limits for the Messages API: the single tokens per minute limit was replaced by two limits, input tokens per minute and output tokens per minute. Input tokens are what the app sends to Claude, and output tokens are what Claude generates. The throttle should keep two counters and compare each with its own limit. For a story generator with tiny prompts and long replies, the output tokens per minute counter is the one to watch most closely.